Senior Digital Skills Class, a Claude marketplace plugin by Lex from SigmaStudioz, is meant for organizing a hands-on digital-skills class for older adults. Its marketplace listing names eight topics for that class: phone basics, QR menus, parking and transit apps, wallet passes, store app deals, video calls, photos and scam safety.